**Help, I get "Your current network can't access this organization" when I open Claude from a café. What can I do?**

Your organization uses IP allowlisting (beta), which blocks addresses that aren't on its list, and the café network isn't listed. Connect to a listed network such as your office network or VPN, then click **Try again**. Reload the page if that button isn't shown.

Alternatively, ask an admin or owner who is on a listed network to add your address. In a Claude Enterprise organization, that person must be an owner or primary owner, since admins can't edit the list.